A grant writer at a nonprofit has a favorite Claude model that she picks in Claude.ai. When she opens the Claude sidebar in Word to revise a proposal, that model is missing from the list, and she wonders whether the installation went wrong.

A shorter list is expected. Claude for Word belongs to Claude for M365, the Claude add-ins for Microsoft 365 apps, and Claude for M365 offers a curated subset of Claude models chosen because they work best for Office tasks. The add-in can therefore show fewer models than Claude.ai.

A second filter applies when she signs in with her Claude account. Her organization's model access settings carry over, and a model appears only if her role permits it. She can choose from the models shown or ask her admin what her role allows. The support article "Manage model access for your organization" explains how those settings interact with each product.